**When a subagent lacks CLAUDE.md in Claude Code**

Project instructions are missing from a Claude Code subagent's starting context in two cases. Explore and Plan, which are built-in agents, receive no CLAUDE.md and no git status. An agent definition with `omitClaudeMd` set leaves out the user, project, and local CLAUDE.md files. Otherwise, a non-fork subagent, spawned on demand by the user or Claude, gets fresh, isolated context that includes CLAUDE.md, git status, the agent's system prompt, the complete skills from its `skills:` field, and the lead agent's prompt.